The placeholder user message is the stand-in turn included in a `max_tokens: 0` request that pre-warms the Claude prompt cache. Any non-whitespace string is acceptable as its content. The Claude API reads it during prefill, the stage that processes the input, but no answer to it is ever generated. A Python SDK example:

```python
messages=[{"role": "user", "content": "warmup"}]
```